**Q: I found `/contact_center/messaging/messages` in the Zoom Contact Center API, so I figure that's where I post to send a message. Is it?**

No. Sending a message uses a shorter path, `POST /contact_center/messages`, with the operation ID `SendaMessage`. It is the only operation under the Messaging tag of the Zoom Contact Center API.

```
POST https://api.zoom.us/v2/contact_center/messages
```

The path you found belongs to the Logs tag, where the endpoint inventory in the Zoom plugin for Claude lists it as a GET that returns message history (`getMessageHistory`). That inventory also notes that scopes are defined per operation, so check the Zoom API Hub page for `SendaMessage` for the exact scopes before you implement the call.